The initiating-coverage skill from Anthropic's anthropics/financial-services repository has a required response for requests that cover a whole initiation report, such as "Create a coverage initiation report for [Company]". Claude is told not to start any task and not to assume which task comes first. Instead it is to list the 5 tasks (Company Research, Financial Modeling, Valuation Analysis, Chart Generation and Report Assembly) and ask, "Which task would you like to start with?"